Data under Zero Data Retention (ZDR) that must not persist server-side is a reason to turn off two features in a Claude Platform on AWS workspace: uploading files and submitting batches. IAM does this with a Deny that lists `aws-external-anthropic:CreateFile` and `aws-external-anthropic:CreateBatchInference`. The reach of that Deny ends at creation. Actions such as `GetFile` or `ListBatchInferences` are not denied until they are added to the list.